An older museum guide app lets visitors ask Claude about artists, and its web lookup was configured a while ago. The developer who inherited it sees newer date stamps on tool versions and asks whether the existing setup must change right away.

The app declares `web_search_20250305`, an earlier version of the Claude API's server-side web search tool. That version is still available. What it lacks is dynamic filtering, in which Claude writes and executes code to filter search results before they reach the context window, improving accuracy and token efficiency. To gain it, the app needs `web_search_20260209` or later on a Claude 4.6 or later model, Fable and Mythos included. For example:

```json
{ "type": "web_search_20260318", "name": "web_search" }
```